A department head asks Luis, the workspace administrator at a design agency, whether everyone on staff can see a certain Claude project or only the small team working in it. He would rather get the answer from a script than ask around.

The Claude Compliance API reports this through "Get project details", `GET /v1/compliance/apps/projects/{project_id}`. The response contains a boolean called `is_private`. False means that all members of the organization can see the project. True means that access is limited to the project's creator and the collaborators who have been specified.

One case is fixed: if `is_coordinated` is true, which marks a project whose conversations are remote sessions instead of chats, `is_private` is always true. Luis will therefore only find organization-wide visibility among projects where `is_coordinated` is false.